A QA engineer's integration tests create a fake user, store a GitHub token for that user, run an agent and then tidy up. Her teardown retires only the user's token container, and she assumes that the token inside goes with it.

That assumption is wrong in Claude Managed Agents. The container is a vault, which holds one end user's credentials, and archiving a vault does not automatically archive the credentials it holds. The two resources have separate archive endpoints. For a clean sweep she archives the credentials first and the vault afterwards, as in this Python SDK teardown:

```python
client.beta.vaults.credentials.archive(credential.id, vault_id=vault.id)
client.beta.vaults.archive(vault.id)
```

Here `client` is an `Anthropic()` instance, and `credential` and `vault` are the objects her test created. If the vault holds several credentials, she repeats the first call for each of them before running the second.